Members of an organization can add a plugin marketplace from a git repository on claude.ai, and an administrator may want the approved-sources list used by Claude Code to cover that path too. It does when the list is configured in the claude.ai admin console. The key involved is `strictKnownMarketplaces`, the managed allowlist of marketplace sources, and setting it in that console makes claude.ai apply it to such additions by anyone in the organization.